A screenwriting app sends a full feature-length script with each request to `claude-opus-5-6` and relies on prompt caching for it. Quick edits hit the cache reliably. The request that follows a long storyboard render misses it.

The render is an async tool on the Claude Messages API: the app replies with `status: "running"`, Claude calls `wait`, and the app holds that call by leaving it unanswered. Since no request is open during the hold, the cache's lifetime simply runs on. A wait that outlasts that lifetime loses the cache.

How long a hold lasts is up to the application, so the cache's lifetime belongs in that decision. The limit is the smaller of Claude's `timeout_seconds` and the wait tool's `max_wait_seconds`, it covers one wait, and Claude can call `wait` again. With neither value set there is no limit, so consider adding one.